Effort, the control for how many tokens Claude spends responding, is configured in a different place in each Claude Platform product. The Messages API takes it on the request as `output_config.effort`. Managed Agents takes it as `effort`, either on the agent's model object or in a session's model override. Both products apply a default level when no value is given, but those defaults do not always agree: for some models the Managed Agents default differs from the Messages API default.